Removing every filter from `GET /v1/compliance/activities` does not guarantee a complete record of attestation changes. Picture a poller that saves its position and requests only what is newer on each run. Someone attests to a security control, the poller advances past that `created_at`, and only afterward does the activity become queryable. The poller never looks back, so the activity is missed. In Anthropic's Compliance API Activity Feed this is the late-activity case, and it can affect any Security posture activity of type `org_security_control_attestation_updated`.